Section 3 of the Claude for Financial Advisors Contributor License Agreement (CLA), v2.2, contains a termination rule for patent licenses. It applies when any entity institutes patent litigation, including a cross-claim or counterclaim in a lawsuit, alleging that a Contribution or the Work (the Anthropic-owned or managed product contributed to) constitutes direct or contributory patent infringement. Any patent licenses granted to that entity under the agreement for that Contribution or Work terminate as of the date the litigation is filed.